Audio scripts for city walking tours come from a team of agents: a lead that splits the route among copies of itself, plus a separately created fact-checker. For a children's tour, the developer swapped in a kid-friendly prompt at the start. The lead and its copies got the new prompt, while the fact-checker kept its original one.

This matches how Claude Managed Agents scopes overrides in multiagent sessions. Values passed through `agent_with_overrides` when the session is created apply to the coordinator (the lead agent) and to its `{type: "self"}` copies. A roster agent referenced by ID, like the fact-checker, always uses its own as-created configuration.

The session's override therefore cannot retune that helper, and any kid-friendly wording it needs has to be part of its own configuration. For the coordinator, the override stays session-local: the agent resource is unchanged and no new version is created.